**Renaming `MyMCP`**

`MyMCP`, the example server class in the Cloudflare Workers MCP (Model Context Protocol) scaffold, is referred to by name in two places in `wrangler.jsonc`. Anthropic's `build-mcp-server` skill warns that if the class is renamed, both `new_sqlite_classes` (under `migrations`) and `class_name` (under the Durable Object bindings) must be updated to match.

```jsonc
"migrations": [{ "new_sqlite_classes": ["MyMCP"], "tag": "v1" }],
"durable_objects": {
  "bindings": [{ "class_name": "MyMCP", "name": "MCP_OBJECT" }]
}
```